Not every earlier fetch in a multi-request turn uses up the allowance that a Messages API request sets for web fetch. Those that Claude issued from code in a previous request of the same turn are exempt. Overshooting the allowance from code also looks different from overshooting it directly: the whole code execution run stops with an error. Both differences from ordinary `max_uses` counting arise because dynamic filtering, in which Claude writes code to trim fetched pages, runs on the code execution tool. That feature needs `web_fetch_20260209` or newer and a Claude 4.6 or later model or Claude Mythos Preview.